Only 100 messages come back from a session that data engineer Lucía knows is much longer. A teammate suggests decoding the token in the response to calculate an offset and jump ahead.

The Claude Compliance API's local session messages endpoint has three pagination parameters. `limit` sets the maximum results per page, with a default of 100, a minimum of 1 and a maximum of 1000. `order` is `asc` for oldest-first, the default, or `desc`. `page` takes the token from a previous response's `next_page` field:

```
GET /v1/compliance/apps/sessions/local/{local_session_id}/messages?limit=1000&page={next_page}
```

Lucía should decline the teammate's shortcut. The token is an opaque string to pass back unchanged and never parse, because its format may change without notice. On very large sessions, some pages return a 400 as too large to read, far more often with `desc`.